# Troubleshooting: Claude Tag sessions run on an unexpected environment

These entries cover Claude Tag in Slack, where an environment supplies a session's setup script, environment variables, and network access level, and a channel rule assigns an environment to channels whose names match a pattern. Test in a fresh thread, because threads already underway keep the environment they started on.

**The channel's picker says Organization default, but sessions run somewhere else.**
That label means only that no environment was chosen on this particular scope. Sessions can still land on an environment from a matching channel rule, from the workspace, or from the **Slack** page (the organization-wide scope). Check each of those.

**The channel matches a rule, but new sessions start on a self-hosted environment.**
Look at the workspace or **Slack** page setting that the channel would use without the rule. If it is a self-hosted environment limited to some members, the rule doesn't replace it, and new sessions start on that self-hosted environment.

**New sessions in a matching channel won't start at all.**
The workspace or **Slack** page setting may point to a self-hosted environment that has been deleted. A channel rule doesn't take over from a deleted self-hosted environment, so sessions stay blocked until the setting changes. An Owner opens the scope under **Claude's access > Channels**, goes to the **Advanced** tab, and picks a different **Environment** under **Sessions**.

**The tools from the setup script are missing even though every setting looks right.**
Check whether the channel has a guest. Where a guest's presence puts Claude on channel-only access, sessions run on the standard environment. The channel setting, channel rules, the workspace setting, the **Slack** page, and the organization default are all ignored in that case.